Domain-specific intelligence is Pattern 5 in Anthropic's "The Complete Guide to Building Skills for Claude". The guide suggests it when a skill adds specialized knowledge beyond tool access. Four key techniques are listed for the pattern: domain expertise embedded in logic, compliance before action, comprehensive documentation, and clear governance. The guide's illustration of it is a financial compliance skill for payment processing.